**When an `ant` request succeeds but the piped body was ignored**

A command like `cmd | ant ...` can return success even though none of the piped fields reached the Claude API. The `ant` CLI stops waiting for stdin after at most 10 ms, and if the request has no unfilled required field, it goes out without the body, silently. Success alone is no evidence that your JSON or YAML was used. The visible symptom tends to appear only when the lost body held a required field: `ant` then usually fails with a `Required flag` error.